**First `user` message of the transcript is nothing but an XML-looking block with a `nonce`. Corrupt data?**

It's a Compliance API remote session from the new projects experience (Claude Enterprise).

**Answer:** That shape is expected. In the new projects experience and in Claude Tag, some text that Anthropic adds for Claude sits between XML-style tags inside a `text` block. The one you describe is `<session-context nonce="...">`, which holds instructions and context for the session, for example a project's instructions and memory. It usually opens the first `user` message and can make up the whole message, and its closing tag repeats the `nonce` attribute. You may also meet `<system-note>`, a note for Claude about things like how to handle the message or what changed in the session. A person can type either tag too.